Schools handle sensitive student data, and for them control over data sovereignty was non-negotiable, according to Anthropic's case study on the education company Dolly. Dolly also had existing deployment and monitoring processes for its AI model to fit into. CTO Owen Morgan said one deployment route keeps Dolly in control of data sovereignty and suits those processes: running Claude through Amazon Bedrock.